**Getting the `ZoomVideo` object without an import statement**

An NPM project obtains `ZoomVideo` by importing it from `@zoom/videosdk`. A plain HTML page that loads the Zoom Video SDK for web through a script tag (the CDN version) gets it another way, which has to happen before `ZoomVideo.createClient()` is called. As the Zoom plugin's session join pattern in anthropics/knowledge-work-plugins shows, such a page reads the object from `WebVideoSDK.default`.

```html
<script src="js/zoom-video-sdk.min.js"></script>
<script>
  const ZoomVideo = WebVideoSDK.default;
  const client = ZoomVideo.createClient();
</script>
```